# Design note: the consent prompt for Bedrock Managed Agents elicitations

**Scope.** This note covers the screen our application shows for an `agent.mcp_elicitation` event in Managed Agents on Amazon Bedrock (beta) whose `request.type` is `"url"`. In such an event an MCP server asks the person to open a link before it can complete a tool call.

**Trust model.** The link's host is `bedrock-agentcore.{region}.amazonaws.com`, with the Region taken from the gateway's `gateway_arn`. Every AWS account shares that host, so it reveals neither who made the link nor where it leads. The service verifies form and host only: `https`, at most 8,192 bytes, no port, user name or password. Link and message both come from the MCP server and are untrusted.

**Who is asking.** The prompt displays `mcp_server_name`, an entry of `mcp_servers` on the agent whose thread made the call. For the tool's name we look up the `agent.mcp_tool_use` event with the id in `mcp_tool_use_id`. For a child thread's call, that event may exist in the child's stream only.

**The link.** We read the event signed in as the person who created the session, because anyone else sees `url` as null. The prompt shows the link in full. Nothing fetches or previews it until the person chooses, and it opens in a browser view unreadable to our application and to any model.

**The message.** `message` is plain text of at most 10,000 characters and is empty when the server gave none. We never turn addresses in it into links. The service removes the link from it: a word containing the link's host becomes `[link removed]`, and the entire text becomes `[link removed]` when another word holds a possibly secret part of the link.